# Questions and Answers on the Delegation and Diligence Lesson

**What does this lesson cover?**
Delegation and Diligence is a lesson in Claude Academy's AI Fluency for Creative Work course, with a 10-minute video. It applies the Delegation-Diligence loop to an actual decision about when AI belongs in creative work and how to use it there.

**Does the loop always end with using AI?**
No. Part of its purpose is building the ability to recognize when to step back and leave a task undelegated. By the end of the lesson, a learner should know both when to delegate and when not to.

**What are the two halves of the loop made of?**
Delegation consists of Problem Awareness, Platform Awareness and Task Delegation, in that order. Diligence consists of the Creation, Transparency and Deployment checks.

**Why does understanding the tool come before assigning work?**
Platform Awareness holds second place because deciding what to hand over is impossible when the tool is not understood.

**Which pitfalls play out over the long term?**
The course identifies convergence and skill atrophy as the long-term pitfalls of AI use in creative practice. It sets them apart from the immediate pitfall, which is reaching for AI without knowing what you want.

**Is every Delegation decision unique?**
According to the course, such decisions tend to cluster around recognizable roles, five in all. The following lesson provides the vocabulary for them.